**Q: I run a small startup and I'm curious how tiny teams stay close to customers. I'd guess the two people behind Juno, the chronic illness assistant, only have time to talk to users once a month or so. Is that right?**

No, they do it far more often. Anthropic's case study on Juno says the founders run five to ten user calls a day, and those calls shape what the app builds next. They keep that pace as a team of two serving more than 100,000 users. For building the product, they rely on Claude Code, Anthropic's coding tool, and Claude Cowork, which can take a task like a pitch deck most of the way to done on its own. "Being a team of two, you have to be extremely efficient," said co-founder and CEO Marshall Gould.